**`response.content` can mix block types**

`response.content` in the Anthropic Python SDK is an ordered list of content blocks, and one Claude Sonnet 5.5 response with thinking and tools can hold several kinds together. The initial response in the Claude Cookbook's multi-tool example had the stop reason `tool_use` and four blocks. First came a `thinking` block with Claude's reasoning, second a `text` block explaining what it would check, and then two `tool_use` blocks requesting the `weather` and `news` tools.

```python
for i, block in enumerate(response.content):
    print(f"Block {i + 1}: Type = {block.type}")
# thinking, text, tool_use, tool_use
```